A new chemistry homework helper is being built on Claude Fable 5.2. During testing one request is refused, and the student's screen shows no answer. The developer had assumed that another model would take over automatically.

Refusal fallbacks on the Claude API, which let another model handle a refused request, are opt-in. Without them a refused request simply stops, which is what the tester saw. New `claude-fable-5-2` code should include the server-side `fallbacks` parameter by default. It is a beta feature: the parameter belongs on the beta messages call, together with the beta header `server-side-fallback-2026-07-01`.

In the Claude Java SDK, that means calling through `client.beta().messages()` with the `MessageCreateParams` from `com.anthropic.models.beta.messages`, and adding `.fallbacksDefault()` and `.addBeta(AnthropicBeta.SERVER_SIDE_FALLBACK_2026_07_01)` to its builder.